Keeping changes minimal in a user's own code takes more than a rule against refactoring if the prompt also hands the model the code. With this line earlier in the prompt, Claude Fable 5.2 still merged duplicated code in over half of Anthropic's test runs:

```text
No drive-by refactors, renames or cleanups
```

That prompt also told the model it was the owner and long-term maintainer of the codebase. For minimal edits, omit that ownership sentence.